**`ContentBlockType` and the other new union enums in C#**

`ContentBlockType` is one of the enums added in v13 of the Anthropic C# SDK (Claude API version `2026-10-21`), with one member for each variant of its union. Such an enum fills the `T` in `ApiEnum<string, T>`, the type that a union's `Type` property now has in place of v12's `JsonElement`. A few unions are distinguished by `Name` or `Command`, for example `BetaMemoryTool20250818Command.Command`, and those properties are retyped likewise. Variant classes are the exception: `TextBlock.Type` remains a `JsonElement`.

```csharp
if (block.Type.Value() == ContentBlockType.ToolUse) { }
```